Every time a test script hits a blocked folder, Hannah gets a terminal prompt with **unsandboxed** in its title, and she declines it by hand. She is a QA engineer who uses Claude Code with Bash sandboxing, and she would rather have those second attempts never leave the sandbox.

Strict sandbox mode fits. By default, Claude can ask to rerun a command outside the sandbox, such as after a failure; strict sandbox mode keeps those retries sandboxed. To turn it on, Hannah types `/sandbox`, opens the **Overrides** tab, and selects the **Strict sandbox mode** option.

Two kinds of command can still run outside the sandbox afterward. The first is anything matched by her `sandbox.excludedCommands` patterns. The second is any command she types herself after `!`. Strict mode addresses Claude's retries, so she also reviews her exclusion list.